A business school lecturer wants a case in which a company was drawn to a new technology but could not adopt it at the expense of what customers already valued. She asks her class what tension the firm had to resolve. GitLab's adoption of generative AI supplies the case. GitLab's AI-powered DevSecOps platform, which covers software development, deployment and security, helps companies manage the entire software development lifecycle. Anthropic's customer story on GitLab says that security and speed are at the core of GitLab's value proposition. GitLab therefore needed to balance AI's potential with taking a privacy-first approach to embedding AI capabilities across the platform. It went on to collaborate with Anthropic and to use Claude, and the story says that GitLab values Anthropic's commitment to transparency and privacy.